**Bundle tools in the Files.com MCP connector**

The Files.com MCP connector, which brings a Files.com site into Claude, includes seven listed tools with "Bundle" in their names. `Create_Bundle`, `Find_Bundle` and `Delete_Bundle` are named for the bundle itself. `Create_Bundle_Recipient` is named for a bundle's recipient. `Create_Bundle_Notification`, `Find_Bundle_Notification` and `Delete_Bundle_Notification` are named for bundle notifications.